Several releases into an inventory tool for small bakeries, Tomasz sees no progress toward his targets. He wants Claude's help working out why, but he isn't sure what to put in front of it.

The MVP stage chapter of Anthropic's "The Founder's Playbook: Building an AI-Native Startup" names three inputs for its product-market fit diagnostic, an exercise meant for founders who have completed three or more iteration cycles without meaningful movement toward their benchmarks. The founder feeds Claude their retention data, their user feedback, and their original problem hypothesis.

For Tomasz, that means the figures showing whether bakers come back to the tool, the comments and requests those bakers have sent him, and his initial statement of the problem he set out to solve. The guide's aim is to work through what the data is saying when it doesn't support the current product, before the founder decides what to do next.